Entra error `AADSTS7000218` appears during brokered sign-in on managed devices when the Entra app for the Microsoft 365 connector in Claude for Government does not accept public clients. Because Claude Desktop authenticates without a client secret, the fix is to open the app's **Authentication** page, switch **Allow public client flows** to **Yes**, and select **Save**. One side effect deserves attention: the same switch opens the device-code sign-in flow, which can be abused in phishing attacks.